**How mid-conversation system messages meet the exact-match rule**

Mid-conversation system messages are entries with `"role": "system"` that a developer appends to `messages` in the Claude Messages API, on supported models such as `claude-opus-5-6`. They work with prompt caching because of where they go. A cache hit demands that the prefix equal a recent request's prefix byte for byte, up to the cache breakpoint. An entry added at the end of the history alters none of the earlier bytes, so the existing cache entry still matches and the API processes only the new message as fresh input.

```json
{"role": "system", "content": "Cite file paths in every answer from here on."}
```